**Q: Since our Primary Owner applied the HIPAA configuration, I haven't been able to use the Code tab in Claude Desktop. Is it banned because it's outside the BAA?**

No, it's inside the BAA. In a Claude Enterprise organization with the HIPAA configuration applied, Claude Code in the Code tab of Claude Desktop is covered under Anthropic's Business Associate Agreement (BAA). It's one of the three places that count as local mode, meaning a session on a member's own computer.

The Code tab is off by default under that configuration. Ask an Owner of your organization to turn on Desktop in Organization settings > Claude Code. Features inside the Code tab become available only after that step.